An administrator at an online tutoring company opens an email from Anthropic saying that the company's encryption key is being refused. It names two workspaces, and he tells the engineers that only those two need attention. A third product breaks an hour later.

This email accompanies the encryption key events of organization webhooks, a beta feature of the Claude API. When a customer-managed encryption key fails or recovers, Anthropic usually emails the organization members who can manage encryption keys. The failure email names workspaces that the key management service (KMS) refused recently, and that list might be incomplete.

To get the full set, he lists workspaces through the Admin API with `include_default=true` and picks those whose `external_key_id` holds the key's ID. Because the email is only usually sent, the team also alerts on the `cmek_key` errors from the Messages API.